# From Policy Sentence to JSON: Expressing Intent in Claude Tag Match Lists

Policies are written with "and" and "or". Claude Tag domain entries, the allow and block rules in a Bundle, encode those words structurally. (They are managed with the Claude Tag API, a beta limited to Claude Enterprise organizations.) Items inside one list of the `match` object are alternatives, so a single fit satisfies the list. The four lists, `hosts`, `ports`, `methods` and `path_patterns`, are cumulative: a request must satisfy all of them.

**Sentence A:** "Claude may read from or post to the wiki host, under `/pages/`."

```json
{
  "match": {
    "hosts": ["wiki.example.com"],
    "methods": ["GET", "POST"],
    "path_patterns": ["^/pages/"]
  },
  "action": {"type": "allow"}
}
```

"Read from or post to" is the or inside `methods`. A `POST` to `/pages/intro` on port 443 fits every list. A `POST` to `/admin` fits three lists, misses the path list, and therefore does not match.

Naming the host and listing methods in an allow entry is how to let just those methods through. One exception applies: a request with a different method, `DELETE` for example, still passes if a credential or another allow entry matches it.

**Sentence B:** "Nothing may be sent to the archive host, whatever the method."

```json
{
  "match": {"hosts": ["archive.example.com"], "methods": null},
  "action": {"type": "block"}
}
```

"Whatever the method" must become `null`. Were the entry to enumerate all seven accepted methods, a `PROPFIND` request would fit no item in `methods`, so it would fail that list and the block would not apply. No `path_patterns` field is needed here, since its default is every path. `hosts`, by contrast, can never be dropped from either kind of entry.